**Controlling the token cap sent on each model call**

Each model call from a self-hosted Claude Managed Agents server carries a `max_tokens` value, and the model's own output limit is the highest it can be. For a model newly added to the catalog, the default is `64000`. That default does not apply to an added ID built from a known model's ID plus a hyphen and extra text. To choose the number yourself, fill in `max_tokens` in the model's entry under `models.settings`.